A night-shift maintenance log assistant moves its traffic to a different workspace at shift change. Technicians notice that a conversation the backup model had been answering returns to the original model right then, and again after long quiet stretches.

Both effects follow from the limits of sticky routing in Claude API server-side fallback (beta header `server-side-fallback-2026-07-01`). Sticky routing sends a conversation's later requests directly to the fallback model that answered. Its scope is one workspace, so it doesn't follow the conversation into another. It lasts about 1 hour, measured from the latest request that it served, so steady activity extends it and a long gap ends it. Even inside that window it is best effort: the requested model can run again at any time. The assistant should handle an answer from either model and check each response to see which one produced it.